The `worker` log of a translation-memory product's agent pod on Azure Kubernetes Service (AKS) reads `refusing to start: this pod can still reach`, followed by `169.254.10.10`. The pool is in use, and the developer worries about what a fix will destroy.

That address belongs to LocalDNS, a DNS proxy on each AKS node. Self-hosted Claude Managed Agents sandboxes in `closed` or `gateway` egress mode don't start while they can reach it. Save Microsoft's LocalDNS configuration template as `localdns.json`, and change the top-level `mode` to `Disabled`. If the test in the release archive's documentation shows LocalDNS on, update the pool:

```bash
az aks nodepool update --resource-group my-group --cluster-name my-cluster --name mypool \
  --localdns-config ./localdns.json
```

The update reimages the nodes. Running commands stop, while `/workspace` files survive. For a new pool, add `--localdns-config ./localdns.json` to `az aks nodepool add`.